**Tool call syntax inside Claude's generated code**

`await query_database({"sql": "..."})` is the form a tool call takes in the Python that Claude writes for programmatic tool calling on the Claude API. The tool's name serves as the function name, its input is passed as a dict, and the call is awaited. When the tool returns a JSON string, `json.loads(...)` converts it into rows the script can sort or sum:

```python
import json

rows = json.loads(await query_database({"sql": "<sql>"}))
```

Supported models such as Claude Opus 5.6 write this code when the request includes code execution tool version `code_execution_20260120` or later and the tool lists that caller in `allowed_callers`.